Research is the Claude feature that is optimal for comprehensive information gathering requiring five or more tool calls over 1-3 minutes. A tool call is a single use of a tool, such as running a search. Web search, by contrast, suits straightforward, factual queries that can be answered with one or two tool calls, like checking the weather.